# Review questions: folders, permission modes and the iOS Simulator in Claude Desktop

All answers describe changes made in Claude Desktop v3.6556.1 (2026-10-22).

**1. A folder was set to Bypass permissions before the update. In which mode does Code start it?**
Code starts it in its default mode. Bypass permissions returns only when the user picks it again and confirms.

**2. Is a folder's permission mode shared between the local computer and remote environments?**
No. The release started saving it separately for the computer, each SSH host and each WSL distribution. On SSH and WSL, earlier picks more permissive than the default stopped applying.

**3. A read-only `allowedWorkspaceFolders` entry is `~/Work/%X%/a`, and `%X%` is unset. What happens?**
The folder holding the variable, `~/Work`, turns read-only. An unsupported variable has the same effect, as does any `%VAR%` on an SSH host.

**4. What changes if the variable starts the read-only entry?**
Every allowed folder turns read-only.

**5. Does `%APPDATA%` in an entry do this on macOS?**
It does not. A variable from another system, such as `%APPDATA%` on macOS or SSH, is still ignored.

**6. A developer wants Claude to test an iOS screen after rotation, with the keyboard hidden. Can Code do that?**
The release gave Claude both controls in the iOS Simulator: rotating the simulator and showing or hiding the on-screen keyboard. It also let Claude press keys such as Return, Delete and the arrows.